`inferenceCredentialKind` is an enum in Claude Desktop's managed configuration that states the credential kind. It was added in v1.8555.0 (2026-05-21), which listed four values for it: `static`, `helper-script`, `interactive` and `vendor-profile`. This name is the MDM (mobile device management) key for plist or registry deployment. The JSON path for local-file or bootstrap remote configuration is `inference.credential.kind`.

```json
{
  "inference": {
    "credential": {
      "kind": "<static|helper-script|interactive|vendor-profile>"
    }
  }
}
```